`CLAUDE_CODE_USE_FOUNDRY` is the variable that you set to use Claude Code with Microsoft Foundry. The Microsoft Foundry option is operated by Anthropic. It is one of the providers on which the Claude Code CLI works, and since authentication determines which features Claude Code can reach, Foundry has its own feature availability, distinct from that of a Claude subscription.